FSLogix profile containers don't fully preserve the data of Claude Desktop on third-party (3P) in every setup. On Windows virtual desktops that reset when users sign out, FSLogix keeps `%LOCALAPPDATA%\Claude-3p\`, but it doesn't keep the package's `LocalCache` folder. Where a user's data is in a `Packages` folder, FSLogix therefore isn't enough, and data that isn't kept, such as chats, tasks, memory, designs, and slide decks, is lost.